**Reference table: from a decoded Entra token to Anthropic settings**

Most Anthropic-side values for an Azure Kubernetes Service (AKS) pod using Entra Workload Identity can be read from a decoded sample of the Entra-issued token. Two records consume them: the federation issuer (one per Microsoft Entra tenant) and the federation rule, which maps matching tokens to an Anthropic service account for Claude API calls.

| Claim | Meaning in a v2.0 token | Where it goes |
|---|---|---|
| `ver` | Token version | Guides the **Token issuer** selector |
| `iss` | `https://login.microsoftonline.com/<TENANT_ID>/v2.0` | Issuer `issuer_url` |
| `aud` | Audience app registration's client ID, `<APP_ID>` | Rule `match.audience` |
| `oid` | Managed identity's object ID | Rule `match.claims.oid` |
| `tid` | Tenant ID | Rule `match.claims.tid` |
| `azp` | Managed identity's client ID (`AZURE_CLIENT_ID`) | Not matched by this rule |

When `ver` is `2.0`, choose **v2.0 (login.microsoftonline.com)** in the Claude Console's **Connect workload** wizard. The selector's default, v1, exists for tenants whose registrations emit v1.0 tokens.

The issuer pairs its URL with `"jwks": { "type": "discovery" }`, since Entra serves an OIDC discovery document at that tenant-specific address.

Copy `aud` exactly as decoded. It is easy to confuse with `azp`, as both are client IDs. `<APP_ID>` names the app registration that stands for the Claude API audience and also appears in the scope `api://<APP_ID>/.default`. `AZURE_CLIENT_ID`, injected by the workload identity webhook, identifies the caller. Neither can replace the other.

The rule's remaining fields do not come from the token: `name`, `issuer_id` (`fdis_...`), a `target` of type `service_account` with `service_account_id` (`svac_...`), `workspace_id` (`wrkspc_...`), `oauth_scope` (such as `workspace:developer`), and `token_lifetime_seconds` (such as `600`).